`VERTEX_REGION_CLAUDE_FABLE_5`, `VERTEX_REGION_CLAUDE_FABLE_5_1`, and `VERTEX_REGION_CLAUDE_FABLE_5_2` override the region for Claude Fable 5, 5.1, and 5.2 when Claude Code uses Google Cloud's Agent Platform. `VERTEX_REGION_CLAUDE_HAIKU_4_5` and `VERTEX_REGION_CLAUDE_HAIKU_5_5` do the same for Claude Haiku 4.5 and Claude Haiku 5.5. In all five names the family comes first and the version follows. Claude 3.5 Haiku is the exception among Haiku models: its variable is `VERTEX_REGION_CLAUDE_3_5_HAIKU`, with the version in front.